# Comparison: Customization and Workflow Automation in the Zoho CRM Connector for Claude

Two capabilities of the Zoho CRM connector for Claude concern how the CRM is configured. Customization deals with modules, fields, and layouts, while workflow automation deals with workflow rules and their task actions.

| | Customization | Workflow automation |
|---|---|---|
| What Claude can create | Custom modules and fields | Workflow rules |
| What Claude can change | Field properties such as label and required status | Existing workflow rules and the sequence they are in |
| What Claude can manage | Page layouts, including activating or deactivating them | Task actions |

Workflow automation also has two actions for inspection: Claude can list workflow rules and review workflow configuration. A request to make a field required or to deactivate a layout is customization, and a request to move one rule ahead of another is workflow automation.

Among the audiences that the connector's Claude marketplace listing calls ideal, these two capabilities line up with CRM admins and developers who configure modules, fields, layouts, and automation. The other audiences it names are sales teams seeking faster lookups and cleaner data, and sales operations teams that run bulk updates.

The claimed benefit closest to configuration work is setting up and administering the CRM faster, without switching between tools. The listing also claims that users spend less time on manual searching, data entry, and repetitive edits, and that they can keep data accurate and consistent at scale.